Whichever permissions an administrator plans to select under **Access** on the Claude for Government Config page must also be added to the Microsoft 365 connector's Entra app, under **API permissions**, as Microsoft Graph **Delegated permissions**. Beyond that list, sign-in always asks for two more, independent of the **Access** selection, so they must be approved too: `offline_access`, located under **OpenId permissions**, and `User.Read`, located under **User**.